**Reusing existing remote-server code for a private server**

Code that already sends Messages API requests to a remote Model Context Protocol (MCP) server needs just a different `url` for a server behind an MCP tunnel, which is a Claude Platform research preview. Body and `anthropic-beta` header stay in the ordinary format of the MCP connector, the feature that passes MCP servers to the Messages API, for example with its `mcp-client-2025-11-20` beta. The value with "tunnels" in its name, `mcp-tunnels-2026-06-22`, is separate and belongs to the Tunnels API.